**Q: Checking my understanding: with PKCE on, a stolen Zoom authorization code gets the attacker nowhere because they're missing the verifier. Correct?**

That matches how the Zoom plugin's PKCE guide, in Anthropic's knowledge-work-plugins repository, describes it. PKCE (Proof Key for Code Exchange) ties the code to a `code_verifier`, a random secret that the app generated and kept. When an attacker intercepts the authorization code and tries to exchange it, Zoom asks for the `code_verifier`. The attacker doesn't have the original one, so the token exchange fails. The legitimate app then exchanges the code with the correct verifier and receives the tokens. Zoom makes the check by comparing the SHA256 hash of the submitted verifier with the `code_challenge` it stored during authorization.